Installing a Claude Code plugin from a marketplace that has not been added yet can be done in a single command since version 2.1.292. The marketplace gets added only when necessary, and it passes through the policy checks that `claude plugin marketplace add` uses before the plugin is installed from it. The option that does this is `--marketplace <source>` on `claude plugin install`.